A research assistant in a sign-language lab wants to save every incoming frame from a Zoom Video SDK session on Windows to disk. She is unsure how many bytes to write from each buffer, and in what order.

The `RawVideoCapture` example in the partner-built Zoom plugin (Anthropic's knowledge-work-plugins repository) handles this in `onRawDataFrameReceived`. The callback returns on null data, locks a `std::mutex`, and reads the dimensions to detect resolution changes. It sizes the brightness plane Y at full resolution and the color planes U and V at a quarter, then writes Y, U and V in that order to a file opened with `std::ios::binary`.

```cpp
if (!data) return;
std::lock_guard<std::mutex> lock(m_mutex);
int width = data->GetStreamWidth();
int height = data->GetStreamHeight();
size_t ySize = width * height;
size_t uvSize = ySize / 4;
if (m_outputFile.is_open()) {
    m_outputFile.write(data->GetYBuffer(), ySize);
    m_outputFile.write(data->GetUBuffer(), uvSize);
    m_outputFile.write(data->GetVBuffer(), uvSize);
}
```